**How do I get Docker Compose to actually start the egress proxy container for self-hosted Claude Managed Agents? A plain `up` doesn't seem to include it.**

The gateway, `cma-egress`, is off by default and has a Compose file of its own. In the directory with `docker-compose.yml`, add its allowed hosts and the file list to `.env`, then start the stack:

```bash
echo 'CMA_EGRESS__ALLOWED_HOSTNAMES=api.github.com' >> .env
echo 'COMPOSE_FILE=docker-compose.yml:docker-compose.egress.yml' >> .env
docker compose up --build -d
```

Any other Compose file that you use gets appended to that `COMPOSE_FILE` line. Check your shell as well: a `COMPOSE_FILE` variable set there overrides the value in `.env`, so unset it.